Plan for a new credential when an organization on Claude Platform is about to be placed under a parent. Tools that fetch Safety Cases with a key made before that change will receive 403 afterward, because such keys lose access when the organization joins. Creating another Console Admin API key after the join resolves the error and lets those tools call the beta Safety Cases API again.